`max_items` is the single optional argument of the `anthropic_rbac_groups` data source in the Anthropic Terraform provider. It takes a Number and sets the maximum number of items to fetch, where each item is an RBAC (role-based access control) Group. Leaving it unset fetches all items, and so does a value of 0. This setting fetches at most ten groups:

```hcl
max_items = 10
```